**`transport` and `token` in the MCP tunnels beta (Anthropic TypeScript SDK)**

`transport` is a read-only object on Tunnel, added to the MCP (Model Context Protocol) tunnels beta in version 0.130.0 of the Anthropic TypeScript SDK, released on 2026-09-30. That version made a second change to the beta: the response to creating a tunnel began returning the relay `token`, which is a one-time value.